**Q: A colleague sent me links to two zipped Claude Code plugins. Must I download them first, or can Claude Code load them from the web?**

You can skip the manual download. The `--plugin-url <url>` flag fetches a plugin `.zip` archive from a URL and loads it for one session, without installing it. For more than one archive, either repeat the flag or pass the URLs space-separated inside one quoted value:

```bash
claude --plugin-url https://example.com/a.zip --plugin-url https://example.com/b.zip
claude --plugin-url "https://example.com/a.zip https://example.com/b.zip"
```

The flag won't work where an administrator has rejected it with the managed `disableSideloadFlags` setting. Claude Code then reports that the flag is disabled and exits `1` without starting.